**Which domains need header injection, and the TLS requirement**

Traffic to claude.ai, api.anthropic.com, claude.com and anthropic.com is what a corporate proxy must match in order to limit Claude to approved organizations. For those domains, TLS inspection has to be turned on, and the action is to inject a header named `anthropic-allowed-org-ids` that carries the allowed organization UUIDs. Together these settings form the proxy rule for Tenant Restrictions, available to Enterprise plans and Console organizations.